Message architecture analysis, a framework in the competitive-brief skill of Anthropic's product-management plugin, examines how a competitor communicates value at four levels. Level 1, Category, asks what category it claims, such as CRM. Level 2, Differentiator, asks what makes it different within that category, such as being AI-powered or developer-first. Level 3, Value Proposition, asks what outcome it promises, such as "Close deals faster." Level 4, Proof Points, asks what evidence it provides: customer logos, metrics, awards or case studies.